Enterprise Frontier Safeguards is a beta feature of Claude Platform. It is available under your agreement with Anthropic, such as the Internal use only terms, the Commercial Terms of Service, and the Service Specific Terms. With this feature, Anthropic writes Safety Cases, which are requests to investigate a set of messages, to a storage bucket that you select, and your team writes its responses to that same bucket.